# The `anthropic_telemetry_destinations` data source

The Anthropic Terraform provider, installed from the source address `anthropics/anthropic` and currently in public beta, manages an Anthropic organization and its Claude Managed Agents resources as code. Among its data sources is `anthropic_telemetry_destinations`, which returns telemetry destinations in a read-only attribute list called `items`. A telemetry destination is a registered OTLP/HTTP endpoint that the API delivers traces to.

Neither of the data source's two arguments is required. `max_items`, a Number, caps how many items are fetched; leaving it unset or setting it to 0 fetches all of them. `workspace_ids`, a List of String, narrows the results by workspace.

Every entry in `items` describes one destination through ten read-only attributes:

- `id`: the unique ID, of the form `tdst_...`
- `display_name`: a human-readable name, null when none was set
- `created_at` and `updated_at`: when the destination was created and last changed
- `endpoint_url`: where its endpoint is
- `header_names`: the names of its registered request headers
- `state`: whether it receives deliveries
- `traces`: its settings for the traces it receives
- `delivery_health`: its most recent delivery results
- `workspaces`: which of the organization's workspaces it covers

The `endpoint_url` attribute is a base URL, returned exactly as it was registered, and it is not necessarily the full address that traces are posted to. At delivery time the API appends the path for the signal being sent, such as `/v1/traces`. The exception is a destination that has `traces.endpoint_url` set, in which case the per-signal path is not appended.